**`disallowed-tools` in Claude Code skill frontmatter**

`disallowed-tools` lists tools whose calls Claude Code denies while a skill is active. It sits in the frontmatter of `SKILL.md` and takes a space- or comma-separated string or a YAML list. For a skill without `context: fork` (the setting that runs a skill in a forked subagent), the restriction covers calls Claude makes after you or Claude invoke the skill, for the rest of that turn. One exception matches deny rules: the field can't block the `EndConversation` tool while any other tool remains.

```yaml
---
description: Background loop
disallowed-tools: AskUserQuestion
---
```